# Worked example: moving from default to custom filtering instructions

Consider a team that reviews its pull requests with the Claude Code Security Reviewer, the GitHub Action in anthropics/claude-code-security-review. The team uses AWS Cognito for all authentication and sets resource limits in k8s (Kubernetes).

Following the documentation's first best practice, the team begins with the default filtering instructions and changes nothing in advance. It notes the false positives that appear, meaning findings that turn out not to be real vulnerabilities, and lets those determine what to modify.

When the time comes to write its own instructions, the team opens `examples/custom-false-positive-filtering.txt` in the repository. That file is a complete example tailored to a modern cloud-native application.

Two more pieces of the documentation's advice shape the wording. The first is to be specific by including details about the security architecture, so the team writes "We use AWS Cognito for all authentication". The second is to document assumptions by explaining why a pattern is excluded, so the team gives the reason "k8s resource limits prevent DOS", where DOS means denial of service. Both sentences are the documentation's own examples.

The team saves its instructions as a text file at `.github/false-positive-filtering.txt` and points the workflow to it:

```yaml
- uses: anthropics/claude-code-security-review@main
  with:
    false-positive-filtering-instructions: .github/false-positive-filtering.txt
```